**New to this. Which setting makes Claude Sonnet 5.6 think harder or think less?**

Effort is the setting you want, and no other request parameter controls how much Claude Sonnet 5.6 thinks. You pass it to the Messages API inside `output_config`. The `thinking` field won't act as a dial, because this model accepts only adaptive thinking, where it chooses for itself when and how much to reason; budgets and off switches are rejected. The levels are `low`, `medium`, `high`, `xhigh`, and `max`, with `medium` as the default. In Python:

```python
client = anthropic.Anthropic()

response = client.messages.create(
    model="claude-sonnet-5-6",
    max_tokens=4096,
    messages=[{"role": "user", "content": "..."}],
    output_config={"effort": "medium"},
)
```